**Q: Auditing keys through the Claude Admin API. How can I tell whether a key acts as a person, a service account, or neither?**

Read the key's `principal` field, which identifies who the key acts as. Its value depends on the key type.

A personal key names a user:

```json
{"type": "user_actor", "user_id": "user_..."}
```

A service account key names a service account, which is a non-human identity with an ID starting with `svac_`:

```json
{"type": "service_account_actor", "service_account_id": "svac_..."}
```

For a workspace key, `principal` is `null`. An audit script should therefore check for `null` first and only then branch on `type`, reading `user_id` or `service_account_id` to find the linked account.